**We're drafting a model shortlist for an agent on Claude Platform on AWS, and it has to compact asynchronously. What makes the cut?**

Fourteen models. Claude Platform on AWS offers background compaction, a summary request that runs while the conversation continues, in beta through the Messages API with the `compact-2026-09-04` header. From the Fable family you have Claude Fable 5.2, 5.1 and 5. Opus is covered by Claude Opus 5.6, 5.5, 5, 4.8, 4.7 and 4.6. Sonnet options are Claude Sonnet 5.6, 5.5, 5 and 4.6, and Claude Haiku 5.5 completes the list. Leave Claude Mythos off the shortlist, because no Mythos model is listed for this feature on Claude Platform on AWS.